A telecom operator's audit job downloads a plugin's files again whenever its scan result differs from the previous night's. The developer is adding handling for `scan_unavailable` and is unsure whether to treat it as a finding or ignore it.

The answer depends on the pattern. In the Plugins API for Claude Enterprise organizations, `content_scan` is the served version's scan result. If every scanned plugin in a response reads `scan_unavailable`, scan results might be unavailable. In that case the job should skip its `content_scan` tests for those plugins in this run, and it should not count the result as a change that triggers a new download of already reviewed versions.

Two patterns do deserve a flag. One is a plugin that reads `scan_unavailable` while other plugins do not. The other is a plugin that reads this way in several runs in a row, so the job needs to remember earlier results.